Three problems come up when an agent works over many sessions: success claimed without evidence, a builder grading its own output, and a new session starting without context. A Default-FAIL contract, a fresh-context evaluator and an agent-maintained handoff address them in that order. Together they form what anthropics/cwc-long-running-agents calls its quality loop. For a human who wishes to observe a run or step in, two additional operator-control hooks ship in the same repo.